A warehouse coordinator wants a stock workbook that totals units by supplier and looks up each item's reorder level. The totals have to be checked before the file goes out, and they need to be visible without anyone opening Excel first.

Anthropic's xlsx skill (`skills/xlsx/SKILL.md` in the anthropics/skills GitHub repository) tells Claude to prefer Excel-2007-era functions for this kind of work: `SUMIFS`, `INDEX`, `MATCH`, `IFERROR` and `SUMPRODUCT`. These need no prefix when written into the file.

The reason lies in how the skill verifies a workbook. Its script `scripts/recalc.py` uses LibreOffice to compute the formulas, and LibreOffice implements fewer functions than Excel. A formula that LibreOffice cannot evaluate has no value until Excel opens the file. For the coordinator's workbook, `SUMIFS` handles the supplier totals and `INDEX` with `MATCH` handles the reorder lookup.

```bash
python scripts/recalc.py output.xlsx
```